HIPAA readiness is one of the organization and workspace settings that stop browsers from calling the Claude API directly, and legacy zero data retention (Legacy ZDR) is another. With such a setting in place, the `anthropic-dangerous-direct-browser-access: true` header, which the API otherwise requires on browser requests, doesn't get the request accepted. The Claude Console has no setting that overrides this block.